**One bad field doesn't discard the whole block**

If an administrator mistypes `permissions.defaultMode` in Claude Code managed settings, the mode is read as `default`. If the bad value is a lock, `permissions.disableBypassPermissionsMode` for instance, Claude Code applies the restrictive value of that lock. In neither case is the surrounding block thrown out. This is per-field repair, which requires Claude Code v2.1.282 or later and covers four blocks: `attribution`, `worktree`, `autoMode` and `permissions`.